For `ant profile set` in the Claude Platform `ant` CLI, the writable keys are `workspace_id`, `base_url`, `organization_id`, `scope`, `client_id` and `console_url`. The command writes one of these keys on a profile, the named record of a sign-in. Writing `workspace_id` comes with a caveat: credentials issued earlier are not rebound, so the new workspace needs a fresh `ant auth login` under the same profile.

```bash
ant profile set workspace_id wrkspc_01... --profile work
```